Step 4 of the vendor-agreement-review skill in Anthropic's claude-for-legal repository is titled "Favorable terms and gaps" and calls for two short lists. "Better than our standard" records terms where the vendor gave more than the team would ask for, which the skill calls trade bait if something has to be given up elsewhere. "Missing entirely" records standard provisions that are absent, most commonly assignment restrictions, audit rights (if the team wants them), force majeure and insurance requirements.